Paused responses, meaning Claude Messages API responses with `stop_reason` `pause_turn`, each hold part of a turn that uses server tools. Once the turn has been continued to its end, the final response contains only the last part. A retry loop that returns just that final response therefore hands back a fragment of the turn. An application that wants to show the whole turn, or to continue the conversation afterward, keeps the paused responses along with the last one.